A publishing tool converts manuscripts to e-book files and keeps each conversation on a message thread. An author cancels a conversion right after the tool sent a progress note that Claude hasn't responded to. The developer tries to swap that note for a cancellation notice in a follow-up request and finds no way to do it.

The conversion is an async tool call on Claude Platform. Ending it here calls for replacing the call's last result with a `failed` result, since no Claude response follows it. On a message thread, however, a later request can't alter a message that came earlier.

The replacement happens in the application's own copy of the conversation. The developer edits the `tool_result` block there, keeping the progress note's output in the new result, and then replays the conversation in a new thread.